Running several AI platforms inside one company calls for building blocks that work across them. One approach keeps Skills, meaning reusable instructions, in local files rather than in Claude Cowork itself, so they can be easily retrieved, modified, and used headlessly throughout the organization and on different platforms. Frequently used custom tools are defined in client-agnostic MCP servers. With Skills and MCP Tools as its core units and its own Zapier MCP servers in use, this is how Zapier pursues interoperability, as Joe Stych, its Head of Product Marketing, explained.